The portfolio-rebalance-review skill in Claude for Financial Advisors states its rule on the number of plans as "One plan, not a menu of approaches". Claude drafts a single rebalance plan and writes no second or third one unless the advisor asks. Each row of that plan is laid out as a draft for the advisor to weigh and is never presented as a recommendation, because the advisor owns suitability and best execution.